`claude-lock.json` is the lockfile of `ant apply` (`ant` CLI 1.30.0 or later). The first run writes it in the directory you run from, so run from the repository root. Its `origin` records where the Claude API resources live, and `resources` is keyed by file path:

```json
{
  "version": 1,
  "origin": {
    "base_url": "https://api.anthropic.com",
    "organization_id": "1b0c2a4d-6c1f-4f0e-9a57-2e8d1c3b4a5f",
    "workspace_id": "wrkspc_01JwQvzr7rXLA5AGx3HKfFUJ"
  },
  "resources": {
    "./agents/summarizer.md": {
      "kind": "agent",
      "id": "agent_011CYm1BLqPXpQRk5khsSXrs",
      "version": "1",
      "hash": "d23251c8d99b3613a64f3f8d87f5fad4",
      "stamp": "1"
    }
  }
}
```